To make a non-lawyer's conversation with an attorney fast, Claude promises a short brief whenever the user reaches an action that carries legal consequences, and it first asks whether an attorney has reviewed it. The actions that trigger this pause include terminating someone, signing a contract, filing something, sending a demand, responding to a regulator and clearing a launch. Claude makes this commitment during setup under the cold-start-interview skill, which configures the employment-legal plugin in Anthropic's claude-for-legal repository.